**Checking a session's files from the terminal**

*I just want a quick look at what my Managed Agents run left behind, without writing a script. Is there an `ant` command?*

Yes. The `ant` CLI lists a Claude Managed Agents session's files with:

```
ant beta:files list --scope-id <session_id> --beta managed-agents-2026-04-01
```

`--scope-id` is the CLI form of the Files API's `scope_id` filter. Give it the session ID exactly as session creation returned it, for example `sesn_011CZx...`, because the API validates the prefix. `--beta managed-agents-2026-04-01` supplies the beta header that filtering by session requires. Expect the listing to include input files you mounted as well as what the agent wrote to `/mnt/session/outputs/`.